**Why run several Claude Cowork plugins at once?**

Because each one's context feeds the others. Anthropic's guide "How teams at Anthropic use Claude Cowork" calls this a compounding effect of layering plugins. Any single plugin is useful alone, the guide says, yet a stack of them amounts to more than the sum, since what one plugin knows informs how the rest are applied. Its example comes from Anthropic's product team. A customer complaint surfaced by the sales plugin, which supplies customer insights from calls and tickets, shapes the priority call made in the product plugin, which covers PRD (product requirements document) structure and roadmap methodology. Usage data from the data plugin, the live analytics layer, grounds that call.